# Worked example: a Windows team on Claude Desktop on 3P

An administrator runs Claude Desktop on 3P (third-party deployments) on Windows laptops. `managedMcpServers`, the key for the organization's MCP servers, holds a `microsoft365` entry and an internal reporting server. Two requests arrive.

**Request 1: connect Microsoft 365 without choosing an account.** The administrator sets `microsoftAuthDefaultAccount` (since 2.26454.0) to `enabled` in place of its default, `disabled`. The picker keeps appearing for everyone. The key has two prerequisites, so each is checked. `microsoftAuthBroker` is not `disabled`, which passes. The entry's `tenantId` is `organizations`, which fails, as `common` or `consumers` would. After it is changed to the tenant GUID, connections use the work account signed in to Windows. A contractor on a guest account and an employee who had disconnected Microsoft 365 on the device still get the picker, which is expected. A personal account or a failed silent sign-in can cause the same. If the key is turned off later, no one is signed out.

**Request 2: stop report calls from timing out.** `mcpToolTimeoutSec` is unset, so calls in the Claude tab end at 180 seconds and calls in Code have no timeout. On the device, forms, approvals and transfers for managed servers are excluded from the count, up to an hour a call, and calls to user-added local servers end after 30 minutes without progress. Only one server is slow, so the administrator sets `toolTimeoutSec` on its entry and leaves the global key unset. The Claude tab's shell tool keeps its 600-second ceiling, which a lower `mcpToolTimeoutSec` would have reduced.